**Two batches, 20 sessions each. One is short chats, the other is hours-long coding runs. Same dream cost since the count matches?**

No, expect the coding batch to cost more. The cost of a dream in Claude Managed Agents scales roughly linearly with two things: how many input sessions it gets and how long they are. Your batches tie on the first and differ on the second. A dream, currently in research preview, reads those transcripts alongside an existing memory store to produce a reorganized one, and its tokens are billed at the standard API rates for the selected model. The linear relationship is approximate, so check `usage` on each dream for the exact totals.